Cost effectiveness and impressive speed were the two qualities that Spencer Chan credited to Anthropic's web search tool. In his view, they would benefit people who need real-time information while using Claude models on his company's platform. Chan spoke as Head of Poe Product at Quora in Anthropic's announcement of May 7, 2025, which reported that Quora was bringing web search to its AI platform, Poe.